**Worked example: preparing one fund's quarterly review with Chronograph GP**

Suppose a private capital general partner (GP) team is preparing the quarterly review of one fund. Chronograph GP, a plugin in the Claude marketplace, gives such teams portfolio monitoring, valuations and analytics against their own Chronograph data. The team has three questions, and a different component answers each.

*Question 1: What does the whole fund look like this quarter?* The team turns to `chronograph-fund-quarterly-review-pack`, which handles a single fund and returns a consolidated pack. That pack contains a fund-level summary, and every portfolio company in the fund gets its own one-pager section.

*Question 2: Which companies are not tracking their plans?* For this the team uses `chronograph-budget-vs-actuals-variance`. Working from Chronograph company metrics, it compares operating actuals with budget or plan for the portfolio companies and computes the variances. Off-plan companies are flagged, and the results are rolled up to the fund.

*Question 3: Where does the fund's value come from?* The relevant component is `chronograph-tvpi-attribution-by-company`, where TVPI means total value to paid-in capital. It uses Chronograph investment metrics to break the fund's total value into each company's contribution, separates realized from unrealized value, and ranks the top contributors and detractors.

At the end, the team holds a consolidated review pack, a variance analysis with off-plan flags, and a per-company attribution of total value for the same fund.